Always available is a mode of Claude's Tool access setting in which all of a user's connectors (connected services) are loaded at the start of every conversation. Claude can then use any of them immediately, without extra steps. The trade-off is that this mode uses more conversation space upfront. All users can select it on Claude, Cowork, Claude Desktop, and Claude Mobile (iOS and Android).